**Q: Can Claude mock up a landing page in our company's brand? And can I move things around myself?**

Yes to both, with Claude Design. It creates visual work such as landing pages, one-pagers, product mockups and interface prototypes. Each one is an artifact, an output that opens in its own window beside the conversation. Bring in your design system and the drafts come back in your brand. On desktop or web you can also edit directly on the canvas by dragging, resizing and aligning elements.

Claude Design is for paid plans that have the design experience turned on, and on Team and Enterprise your admin needs to have turned it on. A request like "Design a landing page for a productivity app with a hero section and feature list" produces a design on an editable canvas.